One agent definition at a solar-panel monitoring company is supposed to fix bugs, and it needs the dashboard's code to do so. The developer searches the agent-creation params for somewhere to name the GitHub project.

Claude Managed Agents attaches repositories when a session is created, using an agent that already exists. In Go, the `Resources` field of `anthropic.BetaSessionNewParams` carries them, next to `Agent`, `EnvironmentID` and `VaultIDs` (the vaults that hold credentials such as the GitHub MCP one):

```go
session, err := client.Beta.Sessions.New(ctx, anthropic.BetaSessionNewParams{
    Agent:         anthropic.BetaSessionNewParamsAgentUnion{OfString: anthropic.String(agent.ID)},
    EnvironmentID: environment.ID,
    VaultIDs:      []string{vault.ID},
    AsyncTools: anthropic.BetaManagedAgentsSessionAsyncToolsParamsUnion{
        OfEnabled: &anthropic.BetaManagedAgentsSessionAsyncToolsEnabledParams{},
    },
    Resources: []anthropic.BetaSessionNewParamsResourceUnion{
        {
            OfGitHubRepository: &anthropic.BetaManagedAgentsGitHubRepositoryResourceParams{
                URL:                "https://github.com/org/repo",
                MountPath:          anthropic.String("/workspace/repo"),
                AuthorizationToken: "ghp_your_github_token",
            },
        },
    },
})
```

The repository is a slice element whose `OfGitHubRepository` variant is filled in.